**Where does the orchestration logic go for "edit, review, test, fix" in Claude Managed Agents? I can't find a place to code the steps.**

There is no orchestration code to write. In a Managed Agents (beta) multiagent session, the lead agent receives delegation tools automatically, and its `system` prompt describes the workflow. For code review with a rostered Concurrency reviewer and Test writer, the prompt can direct the lead to:

1. Make the change itself.
2. In parallel, send the changed paths and invariants to three Concurrency reviewer threads, and the module path and test command to Test writer.
3. Merge and de-duplicate the reviewers' findings.
4. Check each finding against the code before acting on it.
5. Fix, then have Test writer re-run.

The prompt also tells the lead to keep design decisions and the final summary for itself. The three reviewer threads come from one rostered agent spawned several times.